# Immersive View and Camera View in the Zoom Layers API

The Zoom Apps SDK's Layers API renders in one of two views, `immersive` or `camera`. The immersive view is a canvas that holds participants, used by Team mode and Presentation mode. The camera view is an overlay on the user's own camera feed. The Layers API reference in the Zoom plugin of anthropics/knowledge-work-plugins sets out how they differ.

| | Immersive | Camera |
|---|---|---|
| Who `drawParticipant` can draw | Any participant | Only the current user (self) |
| `runningContext` value | `inImmersive` | `inCamera` |
| What that value means | Team or presentation mode | Virtual camera, off-screen rendering |

Immersive rendering carries rules about who starts it and how often. Only a meeting host can set the rendering context to immersive. A single immersive context can exist at any moment, and a second attempt fails with an error. To bring the other participants across, the host must use `sendAppInvitationToAllParticipants`.

The two views are not mutually exclusive in every case: Camera mode and Presentation mode can run simultaneously.

An app learns which view it is in by asking the SDK:

```javascript
const { runningContext } = await zoomSdk.getRunningContext();
```

The value changes automatically when `runRenderingContext()` is called. A third value, `inMeeting`, stands for the default sidebar panel. Calling `zoomSdk.closeRenderingContext()` sends the app back to that sidebar and sets the context to `inMeeting` again.